**Q: I assumed `context_window.total_input_tokens` in the Claude Code status line data was a cumulative count of everything sent during the session. Is that right?**

That's not what it measures. In the JSON that Claude Code passes to a status line script, `context_window.total_input_tokens` and `context_window.total_output_tokens` are the token counts currently in the context window, taken from the most recent API response. The input figure includes cache reads and cache writes.

`context_window.current_usage` holds the token counts from the last API call:

```json
{
  "context_window": {
    "total_input_tokens": 15500,
    "total_output_tokens": 1200,
    "current_usage": {
      "input_tokens": 8500,
      "output_tokens": 1200,
      "cache_creation_input_tokens": 5000,
      "cache_read_input_tokens": 2000
    }
  }
}
```

In this example, 8500 + 5000 + 2000 equals the 15500 input total.